Switching from one kind of API key to another won't get a request like `POST /v1/organizations/ip_allowlist` accepted under the default settings of a Claude Console organization. The block on sensitive Admin API actions covers every key type, whether Console Admin, personal, or service account. The expected credential is an access token with the `org:admin` scope, whose short life limits the harm from a leak. Only an admin can change the default, and doing so gives the same abilities to whoever holds a leaked key. That change is called the exception for API keys.